Some of the Linux workstations at an engineering firm haven't updated their apps in months. The administrator is about to push a policy that restricts downloads from remote hosts, assuming that old versions will ignore a setting they don't know.

For Claude Desktop's `remoteFileDownloads` key, that assumption is risky. The key chooses which files users can download from an SSH host or a WSL Code session, and it requires Claude Desktop 5.1231.0 or later. On earlier versions for Windows and Linux, a profile or policy with this key can turn off other settings, including the inference provider or bootstrap keys.

She therefore updates all devices to 5.1231.0 or later before deploying the key through device management. Until a device updates, its older version doesn't read the value and offers at most what `limited` allows.